# What a brand writes down and what the review checks: a comparison

The `brand-review` skill in the Marketing plugin of Anthropic's `anthropics/knowledge-work-plugins` repository treats voice and messaging twice. Its Brand Voice Documentation Framework says what a brand voice document should record, and its review process, used when guidelines are configured, says what to ask of a draft.

**Voice attributes.** On the documentation side, the framework calls for 3-5 attributes. Each needs its practical meaning, a statement of what it does not mean so that nobody misreads it, and an example. On the review side, the Voice and Tone check asks whether the content matches those defined attributes, and it instructs Claude to flag the particular sentences or phrases that deviate, with the reason.

**Audience and tone.** Audience Awareness records who the brand speaks to (primary and secondary audiences), their concerns, their expertise and the way they expect to be addressed. Tone Spectrum records how the voice adapts across contexts while the brand stays recognizable. The related review questions are whether the tone is appropriate for the content type and audience, and whether any shift in voice feels inconsistent.

**Messaging pillars.** The framework asks for 3-5 core messaging pillars, which are themes the brand communicates consistently, along with their hierarchy and each pillar's link to audience needs. The Messaging Pillars check tests a draft in three ways: alignment with the defined pillars or value propositions, consistency of claims with approved messaging, and whether brand positioning is reinforced or contradicted.